An error saying storage can't be attached for transcripts yet is one for your Anthropic account team, and so is a `check` of `already_registered`. Other checks, apart from `transcripts_support`, you fix yourself by following the `message` and resending. These are the 400 errors you can meet when attaching customer-owned storage (External Storage, Enterprise Frontier Safeguards beta) with the Admin API. A failed check leaves everything unchanged, so `safeguards_storage` isn't attached when the same request is refused over its `transcripts_storage` bucket.